**Q: Our GitHub organization is tightly locked down. What happens in Claude Code if those rules get in the way when I run something like `/autofix-pr`?**

Claude Code finds out before any cloud session exists. When you run a command at the prompt that starts a cloud session, such as `/autofix-pr`, it first checks Claude's access to the repository on GitHub. If GitHub refuses because of an organization policy, Claude Code stops and shows a message naming that policy.

There are messages for three policies: an IP allow list, a single sign-on requirement, and a Microsoft Entra ID Conditional Access policy. Each needs a different fix, so follow the one for the policy named. After the change is made, run the command again.